**We hope to launch a customer billing feature on Claude Platform OAuth next month. Anything about its release stage that should change our plan?**

Yes. Claude Platform OAuth is a Beta Service, which means prerelease software. Anthropic warns that it might not be suitable for production use, so weigh that before you commit to a launch date. Its endpoints, its parameters and its behavior can all change while the beta lasts, and an integration that works today may need edits later.

On the contract side, you use it under your agreement with Anthropic, for example the [Commercial Terms of Service](https://www.anthropic.com/legal/commercial-terms), plus the [Service Specific Terms](https://www.anthropic.com/legal/service-specific-terms).